**`ProxiesTypes` won't import after installing `anthropic` 1.x. What else moved?**

*I'd like the whole list so I can fix these in one pass.*

`ProxiesTypes` is one of several exports renamed or removed in the `anthropic` Python SDK 1.x. Search for these names:

- `BetaBase64PDFBlockParam`
- `READ_MAX_BYTES`
- `ProxiesTypes` and `Transport`, imported from `anthropic`
- `AsyncTransport` and `ProxiesDict`, imported from `anthropic._types`

Imports like the following are what you are looking for:

```python
from anthropic import ProxiesTypes, Transport
from anthropic._types import AsyncTransport, ProxiesDict
```

The import location matters most for a generic name such as `Transport`. One that comes from another library is an unrelated use of the same name and stays as it is. Running `pyright` or `mypy` with 1.x installed cross-checks your search results.